Keeping up with a fast-moving technical field means reading many software blogs and working out what changed each week. Claude Managed Agents offers a quickstart template for that job: the agent scans blogs for one topic and produces a brief every week describing what changed. The template is called Field monitor, and a developer looking for it by identifier will find it under `field-monitor`, which is its console key and also its template value.